**Where the `thinking-display-updates-2026-08-18` beta runs**

`thinking-display-updates-2026-08-18`, the beta for Claude's thinking progress updates (`display: "updates"`), is offered at beta status on these platforms:

- Claude API
- Amazon Bedrock
- Amazon Bedrock (bedrock-runtime)
- Claude Platform on AWS
- Claude Models on Google Cloud (Anthropic managed)
- Claude Models on Google Cloud (Google managed)
- Microsoft Foundry

One platform has its own rule for sending it. On Amazon Bedrock's bedrock-runtime, the beta name belongs in the `anthropic_beta` array of the request body.